Before asking for help with a Zoom Meeting SDK problem, a developer should gather three things: the SDK logs, the SDK version and platform, and written steps to reproduce the issue. That preparation is recommended by the Meeting SDK troubleshooting guide in the partner-built Zoom plugin for Claude, whose resources include the developer forum at https://devforum.zoom.us/. The fourth and final step is to contact Zoom Developer Support at https://devsupport.zoom.us/.